"We already have an incident handbook. Does this replace it?" A director of operations raises the question when her team proposes adding an AI agent to its alert channel. The fictional example policy in anthropics/oncall-kit, `examples/run1-webshop/ONCALL.md`, answers no. Incident severity levels, incident command and stakeholder communications stay with the company incident process, described in the incident-response handbook, and the kit plugs into that process.

The policy puts the boundary in one line: "Claude never runs an incident and never communicates to stakeholders beyond this channel." In the example that channel is `#checkout-oncall`. If checkout went down at the made-up shop, commanding the response and updating stakeholders outside that channel would both happen through the company process, not through Claude.